The mapping step of the `claim-chart` skill's civil mode, in Anthropic's claude-for-legal litigation-legal plugin, records supporting evidence for each element with a pin cite, a citation to the exact spot. Formats include deposition testimony `[Doe Dep. 42:15–43:7]`, a declaration `[Smith Decl. ¶ 12]` and a produced document `[DEF00012345 at 3]`. Admissions, exhibits, expert reports and discovery responses are cited too, and purely legal elements cite a statute or case. Testimonial or documentary evidence gets a verbatim quote with no paraphrase. Contradicting evidence is also cited, and the skill calls it the row's vulnerability.